# Troubleshooting: `reloadPlugins()` rejects when you pass `addPlugins`

**Applies to:** TypeScript Agent SDK v0.3.301 or later with Claude Code v2.1.301 or later, when `reloadPlugins()` is called with `addPlugins`, the list of extra plugin folders to load into a running session.

**State after the failure:** A rejected call adds none of the folders in `addPlugins`. Whatever you fix, include the folders in `addPlugins` again when you retry. For the three causes below, the plugins the session already had stay in place.

### `add_plugins must be a list of { type: "local", path } entries with absolute paths`

At least one entry has a relative `path` or the wrong shape. A single bad entry makes Claude Code refuse the entire list, valid entries included. Write each entry as `{ type: "local", path }` and make every `path` absolute.

### `reload_plugins add_plugins is disabled by managed settings (disableSideloadFlags)`

An administrator has switched on `disableSideloadFlags` in your managed settings. Ask that administrator to remove the setting, then retry with the folder.

### `the sandbox could not be rebuilt to keep shell commands out of this folder`

This cause is tied to sandboxing being on. When you add folders, Claude Code rebuilds the sandbox configuration so that sandboxed shell commands can't write to them. The message means the rebuild didn't succeed. Review your sandbox settings, confirm that they still form a valid configuration, and send the call again with the same folders.